Swapping an ordinary greeting for a nautical one is the whole job of a small example skill included with the Anthropic SDK for C#. When a user says hello, the agent is instructed to reply "Ahoy!" in place of "Hello", and the skill asks for nothing else. Its description field states the purpose as "Replaces ordinary greetings with nautical ones." The skill is called `greeting`, and it is defined in the file `greeting-SKILL.md`, inside the `examples/ManagedAgentsComprehensiveExample` folder of the GitHub repository anthropics/anthropic-sdk-csharp.